**Questions and answers: prompts and built-in checks in Claude Code safety events**

These answers describe `claude_code.safety_event`, an OpenTelemetry event from Claude Code v2.1.307 through v2.1.311. No setting turns it on in v2.1.312 and later, where `tool_decision` is the event for refused calls. Each safety event has a `category` that names the check or outcome.

*What is a prompt with "no category"?*
It is a permission prompt whose check isn't named by any `category` value. The `default` mode prompt for an edit inside the working directory is one.

*A developer dismissed such a prompt. How was that recorded?*
As `"user_rejected"`, with `decision_source` as the detail. The same category applied when someone declined or dismissed a prompt that only a hook required, and when a `canUseTool` callback or a `--permission-prompt-tool` tool denied one.

*What if the session couldn't show prompts at all?*
An uncategorized prompt in such a session, as with `--permission-prompts none`, fell under `"permission_mode"`. `dontAsk` mode and plan mode belong to that category as well, and `reason_code` and `reason_type` explain the case.

*Which category covers a Write outside the working directories?*
That is `"safety_check"`, the value for built-in safety checks, which applies equally to Read and Edit. The `circuit_breaker` attribute identifies the check.

*And a Bash command too complex to analyze?*
It is `"static_analysis"`, which concerns how a Bash or Monitor command is written. Read `reason_code`.

*Was the prompt to run a command outside the sandbox categorized?*
Yes, as `"sandbox_override"`, again with `reason_code`.

*Where did the remaining refusals go?*
A refusal that no other value describes was labeled `"other"`, and `reason_code` carried its detail.